**`user_profile_id` in Delete User Profile**

`user_profile_id` is the only path parameter of the Claude API's beta Delete User Profile endpoint. Its type is string, and its value is the ID of the user profile that should be deleted. These IDs have the form `uprof_...`, as in `uprof_011CZkZCu8hGbp5mYRQgUmz9`. The value replaces the placeholder at the end of the route, as shown here.

```
DELETE /v1/user_profiles/{user_profile_id}
DELETE /v1/user_profiles/uprof_011CZkZCu8hGbp5mYRQgUmz9
```